`id` and `slack` hold the two kinds of identifier on objects in the Claude Tag API, the Claude Enterprise beta for Claude's Slack settings. The top-level `id` is the API's own, for example `slws_011CZkZnWa7xPc3uJfZe5LgT` on a `slack_workspace` or `slch_011CZkZmRt4vNq8sHbYw2KdX` on a `slack_channel`. The nested `slack` object carries Slack's IDs: a `workspace_id` such as `T01ABCD2EFG` and, on a channel, a `channel_id` such as `C05HJKL6MNP`. Channel setup takes Slack's IDs, and later changes to the channel's settings take `id`.